Consider two products built on Claude Fable 5.2. The first is a chat and coding assistant that a person uses interactively for everyday knowledge work. The second is a research agent that tackles hard coding problems during long, unattended runs. They call for different effort levels, the setting that governs thinking, tool calls, turn time, and tokens. The assistant matches `medium`. The agent matches `high`, with the tradeoff that its turns need noticeably more time to complete.